Claude for Financial Advisors, Anthropic's plugin of ready-to-run advisor workflows for Claude Cowork, ships a connector for each of two email systems: Gmail and Microsoft 365. A connector is the link through which Claude draws live data from a third-party tool the firm already uses. The plugin names both systems in the file `partials/connectors/email-examples.md`, which says that either one can be the firm's email and that the list "gives examples, not a preference."